For a security audit that should stay near 64,000 tokens from first thought to final report, a Python SDK developer streams the request through `client.beta.messages.stream`, lists the beta header in `betas`, and states the token total in `output_config`:

```python
client = anthropic.Anthropic()

with client.beta.messages.stream(
    model="claude-opus-5-6",
    max_tokens=128000,
    output_config={
        "effort": "high",
        "task_budget": {"type": "tokens", "total": 64000},
    },
    messages=[
        {"role": "user", "content": "Audit this repo for security issues and report findings."}
    ],
    betas=["task-budgets-2026-03-13"],
) as stream:
    response = stream.get_final_message()
```

Here `max_tokens` is 128000 and is a separate argument. The `task_budget` entry is what activates task budgets, a Claude API beta in which the total is advisory and covers the whole agentic loop.